A dog-walking marketplace plans to move its Claude account logins to RS256 signatures, and the support lead drafts an email that warns walkers about being logged out and having to reconnect their profiles. The backend developer checks whether the email is needed.

The switch itself gives no reason for those warnings. In Sign in with Claude (beta), moving an app to RS256 doesn't revoke refresh tokens and doesn't change `sub`, the token value that the marketplace stores against each profile. It does apply to refreshes as well as sign-ins, so the code for both paths must accept RS256. It takes effect within 2 minutes, and a library that accepts one algorithm might reject a sign-in in that time.

The move can be undone. Setting **ID token signing algorithm** to **ES256** in the Claude Console switches the app back.